Tomasz runs training for a multi-asset desk and has to sort a tool's capabilities by team, so that the bond, currency and stock specialists each see only what concerns them.

The LSEG plugin for Claude already comes organized that way. Its marketplace listing groups eight workflows into three areas:

- **Fixed Income & Rates:** Bond Relative Value, Swap Curve Strategy, Bond Futures Basis and Portfolio Review.
- **FX & Macro:** FX Carry Trade and Macro & Rates Dashboard.
- **Equities & Derivatives:** Equity Research and Option Volatility.

Half of the workflows therefore go to the fixed income session, and the other two sessions cover two each. Tomasz also notes for attendees that the plugin is designed for analysts, portfolio managers, traders and strategists with active LSEG data entitlements.